**So Claude Managed Agents is basically the Claude Agent SDK under a new package name, still running on my server?**

No. The two differ in who hosts the agent. A Claude Agent SDK agent runs inside a process that you operate. Claude Managed Agents, which is in beta under the header `managed-agents-2026-04-01`, runs the agent in Anthropic's infrastructure.

The resemblance you noticed is real, because agents, tools and sessions are concepts in both products. For that reason, migrating is largely a mapping exercise: each SDK configuration object is matched to its API-side equivalent. `ClaudeAgentOptions(...)` turns into an agent made with `client.beta.agents.create(...)`, and `ClaudeSDKClient` or `query(...)` turns into a session made with `client.beta.sessions.create(...)`. On Amazon Bedrock, parts of this migration don't apply as written, so read the Bedrock-specific Managed Agents guide first.